The translation kickoff prompt of the Claude Code Migration Kit tells Claude not to run the compiler during Step 3, because the compiler "grades everything next step". There is one exception. If Step 4 has dissolved into the translation loop, as described under Step 4 in the kit's README, then §0 of the rulebook names a cheap in-loop referee, meaning a check that runs within the loop itself.